**Q: `/semester-handoff` arguments? Can I run it on one case only?**

You can. The `/semester-handoff` skill in Anthropic's legal-clinic plugin (anthropics/claude-for-legal), which writes end-of-semester case handoff memos for law school clinics, takes two arguments, and both are optional. Its argument hint reads:

```
[--semester=YYYY-term (default: current)] [--case=[case_id] (for a single case)]
```

`--semester=YYYY-term` names the semester being handed off and defaults to the current one if you leave it out. `--case=[case_id]` runs the skill for a single case, which is the option you are asking about.